Hoping to shave response time, Dmitri has his recipe-database server start running an assistant's query immediately and check the caller's credential at some later point. One test shows partial results going out to a caller whose credential was later found to be bad.

The order is wrong for a Model Context Protocol (MCP) server. The MCP authorization specification (2026-07-28) says MCP servers MUST validate access tokens before processing the request. An access token is the credential the MCP client presents, and validation has to ensure that it was issued specifically for that MCP server. Servers MUST also take all necessary steps to ensure no data is returned to unauthorized parties. Dmitri moves the token check ahead of the query, confirms that the token was issued for his recipe server, and makes sure a failed check returns no data.